**Q: We don't have Fusion hooked up. My understanding is quote-build can still get hours from geometry without it. Correct?**

A: Correct. The feature path of the quote-build skill in Claude for Manufacturing always runs where a confirmed geometry estimate exists, with or without Fusion. It works operation by operation from the estimate's `features` rows. Setup hours come from the operation's machine class in the plant's `Machine classes` table, carrying that value's basis tag. Tool changes are the count multiplied by `Tool change min`, also labelled with its basis. Cut time is calculated per feature from the cutting data. Outside processes carry no machine time; their lead time, for example "black oxide, 5 working days per lot", goes to the date check.